When functionality available in one version of a protocol has no clean equivalent in another version, the result is effectively two separate protocols. To avoid that split, the Model Context Protocol (MCP) design for statelessness treats the choice of transport as nothing more than an implementation detail, so the STDIO transport becomes stateless alongside HTTP. This reasoning comes from SEP-2575, "Make MCP Stateless", which was created on 2025-06-18 and reached Final status. It is kept as a historical record, with the current specification being the authority on requirements.